**On for some roles** is a caption that can appear beside the **Project coordinator** toggle at **Organization settings > Projects** in a Claude Enterprise organization that uses custom roles. It signals that a custom role lacks one of the six permissions required for Projects, the public beta Claude Code feature in which Claude coordinates tasks as threads. Select **Edit role access**, next to the same toggle, to add the missing permissions.